# Questions and Answers About the wage-hour-qa Skill

**What is it, and where does it live?**
It is a skill in the employment-legal plugin, published in Anthropic's GitHub repository anthropics/claude-for-legal. Its subjects are classification, overtime, meal and rest breaks, leave and final pay. Answers are given for a particular state or country, and the controlling rule is researched and cited, not recited from memory.

**What if a user forgets to name a state?**
The skill instructs Claude either to ask or to use the state with the largest headcount and say that it has done so. A question about an individual is tied to where that employee works. A policy question is researched against whichever jurisdictions in the organization's footprint (the states and countries where it has staff) are most likely to be the most restrictive on that topic.

**Does it decide whether someone can be a contractor?**
When asked "Can we classify this person as a contractor?", it hands off to `/employment-legal:worker-classification` if the facts are not already clear. The skill's position is that the right classification test varies with jurisdiction and purpose.

**Do in-house teams need to choose a matter?**
By default they do not. The `## Matter workspaces` setting in the practice-level CLAUDE.md is disabled for in-house users, so practice-level context is used.

**What changes when matter workspaces are enabled?**
With no active matter, Claude is to ask for one, which the user sets through `/employment-legal:matter-workspace switch <slug>` or waives by saying `practice-level`. The matter's `matter.md` is loaded, and outputs go to `~/.claude/plugins/config/claude-for-legal/employment-legal/matters/<matter-slug>/`.

**Can Claude consult a second matter's files?**
The skill permits that only when `Cross-matter context` is `on`.